**Q: I've got a backlog of local session IDs and some return `Local session not found.` from the Compliance API. Keep them or drop them?**

Decide by checking the list of local sessions, meaning sessions that run on users' machines:

```text
GET /v1/compliance/apps/sessions/local
```

When a session no longer appears there, its content has aged past retention, or the session is otherwise no longer in an organization your key can read. In both cases the transcript is not retrievable, so remove that ID from your queue.

One case calls for keeping the backlog. If every call, the list included, answers with `Local sessions are not available.`, the endpoints themselves are unavailable to your parent organization; hold the IDs and retry on your next scheduled run.